**We're on Claude Platform on AWS. Do I rename External Storage with the same `api.anthropic.com` URL and Bearer key?**

No. On Claude Platform on AWS, the beta Update External Storage request goes to a regional AWS host and is signed with your AWS credentials through curl's `--aws-sigv4` and `--user` options:

```bash
curl https://aws-external-anthropic.$AWS_REGION.api.aws/v1/organizations/external_storage/$EXTERNAL_STORAGE_ID \
    -H 'Content-Type: application/json' \
    -H 'anthropic-version: 2026-10-21' \
    -H 'anthropic-beta: efs-2026-10-01' \
    --aws-sigv4 "aws:amz:$AWS_REGION:aws-external-anthropic" \
    --user "$AWS_ACCESS_KEY_ID:$AWS_SECRET_ACCESS_KEY" \
    -H "x-amz-security-token: $AWS_SESSION_TOKEN" \
    -H "anthropic-workspace-id: $ANTHROPIC_AWS_WORKSPACE_ID" \
    -d '{
          "display_name": "x"
        }'
```

Your session token travels in `x-amz-security-token`, and the workspace ID in `anthropic-workspace-id`. The version and beta headers match the direct API call. For storage whose `provider_config.type` is `aws`, the ID in the path is the bucket ARN.